On the Claude API and on Claude Models on Google Cloud (Google managed), a computer use agent built for Claude Sonnet 5 could stop working once its model was changed to Claude Sonnet 5.5, released September 28, 2026. The cause was the tool version in the request. Claude Sonnet 5.5 did not accept the earlier computer use tool on those platforms, and the identifier to look for in the code is `computer_20251124`.